# Decision guide: one memory store or several?

Claude Managed Agents memory stores (beta) are collections of text documents that an agent can consult across sessions. You attach them as `memory_store` entries in a session's `resources` array. Use more than one when portions of memory differ in who owns them or who may change them.

**Do many sessions need the same reference material?** Put standards, conventions and domain knowledge in a single store, attach it read-only to all of those sessions, and give each session its own read-write store alongside.

**Does your product have natural units?** Create a store for each end user, team or project. All of them can run against one shared agent configuration.

**Does some memory live on a different timeline?** Separate out a store that should outlive any individual session, or one that you plan to archive on its own schedule.

**How many will one session need?** The ceiling is 8 memory stores per session, so count the shared, team, project and user stores that a single session would attach together.

**Must the agent modify this store?** If not, set `access` to `read_only`. The default is `read_write`, and a writable store is a place where prompt injection from untrusted input could leave malicious content. Reference material and shared lookups belong in read-only stores.

**Will the agent know what each store is for?** It is shown each store's `name` and `description`. When a session needs more direction, add the optional `instructions` field to that store's entry, for example "User preferences and project context. Check before starting any task." This text is specific to the session and limited to 4,096 characters.